Museum curators sometimes know an object's catalogue number and sometimes only what it is called. Ingrid, who builds their assistant's server, published two nearly identical lookup actions to cover both cases and would like to merge them. One tool can do it in the Model Context Protocol (MCP), because the 2026-07-28 schema lets a `Tool`'s `inputSchema` use composition keywords such as `oneOf`. She declares both properties at the root and puts nothing but `required` in the branches:

```json
{
  "name": "find_resource",
  "title": "Resource Finder",
  "description": "Find a resource by ID or name",
  "inputSchema": {
    "type": "object",
    "properties": {
      "id": { "type": "string" },
      "name": { "type": "string" }
    },
    "oneOf": [{ "required": ["id"] }, { "required": ["name"] }]
  }
}
```

The string types belong at the root because type constraints placed inside `oneOf` branches are not enforced for whichever branch does not match.